**Org-level Review runs in Claude Code Review: same choices as for a repo?**

The same three, with one addition. On a GitHub organization's row in the **Repositories** table (**Organization settings > Claude Ship** on claude.ai), **Review runs** offers:

* **Once after PR creation**: a review when a pull request is opened, reopened, or marked ready for review
* **After every push**: a review on pushes to the pull request branch
* **Manual (@claude review)**: a review on request, by commenting `@claude review`
* **Off**: Code Review is turned off for that organization, including repositories added one at a time

Whichever option you pick, automatic reviews skip drafts and pull requests from forks.